**Running `/status` on each laptop to confirm our Enterprise Admin Console hooks landed is getting old. Is there a fleet-wide way?**

`/status` in Claude Code shows only one computer. To see every computer that sends telemetry, use your own OpenTelemetry collector. In the console, fill in **OTLP endpoint** on the **Telemetry & updates** page. Next, add this `env` entry to the JSON on the **Claude Code** page, beside your `hooks`, so the data includes each computer's name:

```json
{
  "env": {
    "OTEL_RESOURCE_INCLUDE_HOST": "1"
  }
}
```

Claude Code doesn't send the computer's name to Anthropic. Each session then sends log events such as `claude_code.hook_registered` to your collector. Sessions that send nothing, such as a signed-out developer's, won't appear.